**Scheduling a reconnect so the gap stays short**

A developer of a newsroom headline assistant disconnected a publisher at 9 a.m. and emailed a reporter asking for reapproval. The person who handled it was away until evening, and requests billed to the publisher failed all day.

Under Linked billing in Claude Platform OAuth (beta), relinking a connection that has a refresh token starts with an unlink while that connection is active. Billing through the connection is off from that moment until the app successfully exchanges the code from the new approval. The gap therefore includes any time spent waiting for the customer.

Before unlinking, settle on a time with someone who holds the Admin or Billing role in the customer's Claude organization. At that time, unlink, send them to approve with the existing user profile and the same scope, exchange the code, and store the new `connection_id` and OAuth tokens.